**Isn't it wasteful to pick Claude Opus 5 and then run it at `low` or `medium` effort?**

No. On Claude Opus 5, use `low` and `medium` liberally as your primary control for token cost and response time, wherever your evals show that quality holds.

The model supports all five levels of `output_config.effort`. Start with the default, `high`, and adjust from eval results. Step up to `xhigh` for demanding coding and agentic work, or to `max` when a task justifies unconstrained token spending.

If your current values came from an earlier model, don't reuse them. Run a fresh effort sweep, testing the levels against your evals on Claude Opus 5.